**I've been spacing my Claude Code mod's toasts more than two seconds apart because faster ones get dropped. Is that rule still in force?**

That rule belongs to releases before v2.1.290. On those versions, Claude Code dropped a toast raised within two seconds of the last one it had shown for your mod, and the debug log line for the dropped toast read `within 2000ms of the last; dropped`. On v2.1.290 or later, a missing toast has some other cause. In the classic renderer a newer toast from your mod can replace an older one, and fullscreen rendering draws at most three at a time. In both cases, putting the messages in one `$.ui.toast` call solves it.